**Q: Reviewing a PR that adds four breakpoints to our Claude API client. Anything I should check before arguing about their positions?**

Check the architecture first, since it outweighs where `cache_control` markers sit. Three questions cover it:

1. Is the system prompt frozen, with no date, mode or user name interpolated into it?
2. Do the tool list and the model stay the same throughout a conversation, with tools sorted by name?
3. Do forked calls, such as summarization, compaction or sub-agents, copy the parent's `system`, `tools` and `model` verbatim and add their content at the end?

Prompt caching is a prefix match, so a change early in the prompt invalidates every breakpoint after it. Fix any "no" above, then review marker placement.